Raj sells camping gear and shows matching products in a sideways row inside Claude. A search for tents returns twenty-five cards of different heights. Some carry a paragraph of specs, and each has buttons for buying, saving and sharing. Shoppers give up halfway along.

The row is an inline carousel, the side-by-side browsing display of an MCP App, which is an interactive interface within a Claude conversation. Anthropic's design guidelines keep carousels to 3-8 items so they stay scannable. Each card has an image, a title, up to 3 lines of metadata and an optional CTA (call to action), with only 1 CTA per card. Card dimensions stay consistent within a carousel, and so does the visual hierarchy across cards. Raj trims the results to eight equal-sized cards, each with three short spec lines and one button.